Create User Profile, a beta endpoint of the Claude API, registers a platform's end customer. On the direct Claude API, curl calls it at `https://api.anthropic.com/v1/user_profiles` with three headers: the JSON content type, the API version `2026-10-21`, and an `Authorization` header holding the Anthropic API key as a bearer token. The JSON body follows `-d`.

```bash
curl https://api.anthropic.com/v1/user_profiles \
    -H 'Content-Type: application/json' \
    -H 'anthropic-version: 2026-10-21' \
    -H "Authorization: Bearer $ANTHROPIC_API_KEY" \
    -d '{
          "external_user_details": {
            "account_status": "active",
            "country": "US",
            "entity_type": "business",
            "onboarded_at": "2024-11-02T08:15:00Z",
            "reference_id": "user_12345"
          },
          "metadata": {},
          "name": "Example User"
        }'
```